**Q: I've got my CA files for a Claude MCP tunnel. What names and extensions should the proxy's own certificate carry? Is it long-lived like the CA?**

It is much shorter: the Docker Compose quickstart for MCP tunnels on Claude Platform (research preview) signs it for 90 days. The common name is the tunnel domain, held in `TUNNEL_DOMAIN`, and the subject alternative names cover that domain plus its wildcard. On macOS/Linux:

```bash
cat > data/tls.ext <<EOF
subjectAltName = DNS:${TUNNEL_DOMAIN},DNS:*.${TUNNEL_DOMAIN}
authorityKeyIdentifier = keyid,issuer
extendedKeyUsage = serverAuth
EOF

openssl req -newkey rsa:2048 -nodes \
  -keyout data/tls.key -out /tmp/server.csr \
  -subj "/CN=${TUNNEL_DOMAIN}"
openssl x509 -req -in /tmp/server.csr \
  -CA data/ca.crt -CAkey data/ca.key -CAcreateserial \
  -out data/tls.crt -days 90 -extfile data/tls.ext

chmod 644 data/tls.key
```

You get `data/tls.crt` and its RSA 2048 key `data/tls.key`. The final `chmod` step appears only in the macOS/Linux instructions.